# Questions and answers: who can message Claude in Slack with Claude Tag

**Does everyone who uses Claude Tag need a particular seat?**
Not for channels. Mentioning `@Claude` in a channel works without regard to the seat the sender holds. Seats matter for one-to-one direct messages (DMs).

**Why are DMs treated differently?**
A one-to-one DM with Claude runs on the user's own claude.ai account, and that account needs a qualifying seat.

**Which seats qualify?**
Any seat that includes Claude Code does. On the Enterprise plan there is a second route: Cowork access on a **Standard** seat or a usage-based **Chat** seat.

**What does a user without such a seat see?**
Claude answers in the DM:

> Your Claude account is connected, but it doesn't have access in this organization yet, usually because it needs a seat that includes Claude Code. A Claude admin can add one in your organization's settings. Once they do, mention me here and I'll pick this back up.

**Who resolves it, and where?**
An admin assigns a qualifying seat at `claude.ai/admin-settings/members`, the **Members** page.

**Does the user have to start over afterward?**
No. Mentioning Claude in the same DM thread is the next step, and a reply that replaces the notice shows the seat took effect.

**Is "That message didn't get through to Claude." also about seats?**
It isn't. That text appears when requests arrived faster than Claude accepts them at that moment. The user waits a few seconds and mentions Claude again.